A developer running a homework-help app on the Claude API wants answers to finish much sooner and notices that many tokens are spent on reasoning before the reply. The most aggressive option is turning thinking off, on models that accept that setting. It removes the thinking tokens altogether, so the task usually gets shorter.

Among the Claude API's latency levers, this is the steepest capability trade: it can cost a large share of quality. It belongs with the tradeoff levers (fast mode, effort, model choice), which exchange dollars, capability or answers for seconds. Unless the request or the latency profile sets another order, these are tested after display settings and after loop and output changes. The developer should run the app's eval with thinking on and off, and compare the seconds saved with the homework answers lost.